Ben created a key in Canvas LMS last week for his university's Claude for Education rollout and did not write down the identifier it generated. Today he is in Claude for Education under Organization settings > Connectors, with the Canvas settings modal open and the **Client ID** field empty.

The value can be looked up. For the Claude LTI, the LTI 1.3 integration between Claude for Education and Canvas, the Client ID is found in Canvas under **Admin -> Developer Keys**. It is the ID generated for the Claude LTI developer key, the same one entered when installing the app "By Client ID." Ben copies it into the modal, adds the Canvas Domain and Deployment ID, and clicks "Save Changes."